**How `crm-autopilot` Handles HubSpot Contact Records**

The `crm-autopilot` skill belongs to Anthropic's Small Business plugin, published in the GitHub repository anthropics/knowledge-work-plugins. It works with HubSpot, and a reference file named `hubspot-fields.md` defines how far it may reach. That file lists the HubSpot objects, properties and activity types that the skill reads from and writes to. A field that does not appear on the list is out of scope, and the skill leaves it untouched.

For contact records, the list of writable properties has four entries: `email`, `firstname`, `lastname` and `company`. The instruction for everything else is direct: "Do not write any other contact properties." Owner, lifecycle stage and lead source are singled out as user-managed fields that the skill must never overwrite.

The four writable properties follow different rules. The `email` property is the primary identifier. The skill relies on it to look a person up and to deduplicate, which means avoiding two records for the same person. It is always set when a contact is created. A search on it is a case-insensitive exact match, so `Dana@example.com` and `dana@example.com` count as the same address, while a different spelling does not match.

The other three properties depend on what information is available. The skill takes `firstname` and `lastname` from an email signature or a calendar invite when one supplies them, and it leaves them blank if the name is unknown. It sets `company` from the domain in an email signature or from the calendar organization, if either is available. A contact that the skill creates therefore always has an email address, but it may have no name recorded.